**Q: How does the `k12-lesson-differentiation` skill keep the math teacher plan from describing worksheets that don't match what students get?**

It makes Claude write the Worksheet tasks row of the Tier Design table last. The math reference in anthropics/k12-teacher-skills says to read each tier's final worksheet top to bottom and name every printed task in order: problems with their printed scaffolds, tier-only add-ons, the exit ticket, the "If you finish early" task and the Reflect prompt. Its sample entry begins "P1 (tape diagram + frame), P2 (frame), P3".

Nothing unprinted may be named, such as "on request" supports or a dropped organizer, and no cell may be copied from another tier. Items are listed, not restated; a line that restates worksheet content is the most common length overrun.